`aws sts get-caller-identity` is the check to run when Claude Code keeps showing `AWS credentials expired or invalid` even though the refresh command succeeded. It confirms whether the AWS identity is valid outside Claude Code. Run it in the same shell and with the same profile that Claude Code uses:

```bash
aws sts get-caller-identity
```

The error itself comes from a 401 returned by Claude Platform on AWS or the Mantle endpoint.